# Decision guide: server-managed or endpoint-managed settings for Claude Code?

Claude Code can be configured centrally in two ways. Server-managed settings, available on Claude for Teams and Claude for Enterprise plans, come from Anthropic's servers. Endpoint-managed settings are placed on devices through mobile device management (MDM) configuration profiles, macOS managed preferences, Windows registry policies, or managed settings files. Four questions settle which to use.

**1. Is your provider or gateway set at claude.ai under Organization settings > Desktop 3P?**
If so, follow the Enterprise Admin Console guide instead of the server-managed settings guide.

**2. Are your devices enrolled in MDM or another endpoint management solution?**
If they are, endpoint-managed settings are the best fit. Their security guarantees are stronger, because the settings file can be protected from user modification at the OS level. If you have no MDM, or your users work on unmanaged devices, server-managed settings are the best fit.

**3. Do developers run cloud sessions in Anthropic-hosted environments?**
Endpoint-managed settings don't reach those sessions. An organization that already deploys endpoint-managed settings should configure server-managed settings as well.

**4. Do sessions run in a self-hosted environment?**
Those sessions also read the managed settings file in the runner image. Settings precedence determines when that file applies.

| Situation | Direction |
| :- | :- |
| No MDM, or unmanaged devices | Server-managed settings |
| Devices in MDM or endpoint management | Endpoint-managed settings |
| MDM plus Anthropic-hosted cloud sessions | Configure both |
| Provider or gateway set under Desktop 3P | Enterprise Admin Console guide |